Who decides whether an invention gets a patent filing, and in what manner? A registered patent attorney or agent does, according to the notice that non-lawyer users are to receive at the end of an invention screen memo. The same notice describes the memo as a tool for screening the user's invention disclosure and says that it should not be read as an opinion on patentability. This wording is prescribed by `/invention-intake`, the first-pass invention screening skill in the ip-legal plugin of Anthropic's claude-for-legal repository on GitHub.